# Change briefing: our identity provider takes over provisioning for Claude Enterprise

**Audience:** owners of scripts that call the Admin API for our Claude Enterprise (claude.ai) organization.

**The change.** We are enabling SCIM provisioning, so the identity provider will provision users, manage membership and provision groups. Some API writes that succeed today will be rejected afterward.

**Expect a 400 from:**

- *Invite creation.* This applies whenever users are provisioned automatically, whether by SCIM or by JIT.
- *Member removal.* This applies because SCIM provisioning puts membership under the identity provider.
- *Role updates, only if we go further.* They are rejected when the provider manages roles, which is the case with advanced SSO or advanced SCIM provisioning.

**No edits needed for:**

- Read requests, which work in every single sign-on mode.
- Signing a member out everywhere (in beta), which is equally independent of the mode.

**Groups need a branch.** A key with `write:rbac_groups` can still create, rename and delete groups and change who is in them. The exception is any group with `source_type: "scim"`. Its name and membership belong to the identity provider, and the API cannot alter them.

The membership audit shows the effect. Its comparison step stays as written: page through `GET /v1/organizations/rbac_groups/{rbac_group_id}/members` and match the emails with the provider's roster. Its removal step, `DELETE /v1/organizations/rbac_groups/{rbac_group_id}/members/{user_id}`, must now skip `scim` groups and report those names so that they can be removed in the identity provider.